**Create or update? Comparing the two memory writes in Claude Managed Agents**

Two operations write memories in Claude Managed Agents (beta; memory store requests use the header `anthropic-beta: agent-memory-2026-07-22`). A memory is one text document, up to 100KB, inside a memory store. It can be named in two ways, by its `path` and by its `mem_...` ID, and each write operation uses a different one.

| | CreateMemory | UpdateMemory |
| --- | --- | --- |
| Request | `POST /v1/memory_stores/{memory_store_id}/memories` | `POST /v1/memory_stores/{memory_store_id}/memories/{memory_id}` |
| Target | a `path` | an existing `mem_...` ID |
| Effect | adds a memory | changes `content`, `path`, or both |
| `precondition` | not accepted | optional |
| `409` error | `memory_path_conflict_error` | `memory_precondition_failed_error` |

CreateMemory (SDK method `memories.create`) does not replace a document. When the path is taken, it fails with `409`, and the error carries `conflicting_memory_id`, which identifies the memory that is already there. That ID is what UpdateMemory needs if the intent was to change the existing text.

UpdateMemory also covers renaming, since a new `path` moves the memory. It is the only memory operation that takes a `precondition`, which makes the write depend on the content's SHA-256 hash:

```json
{
  "content": "Revised text",
  "path": "<new path>",
  "precondition": {"type": "content_sha256", "content_sha256": "<hash>"}
}
```

If the hash in the precondition doesn't match, the request is refused with `409` and `memory_precondition_failed_error`. The two failures share a status code, so error handling has to look at the error type: one means the path is occupied, and the other means the content is not what the caller expected.